**Q: I found Zoom's `zoomapps-customlayout-js` sample. It's official, so I assume it's current?**

It's official, but the zoom-apps-sdk skill in the partner-built Zoom plugin for Claude marks it Stale. `zoomapps-customlayout-js` demonstrates the Layers API, Zoom's interface for immersive and camera rendering, and the skill lists it as last updated Nov 2023 on Zoom Apps SDK ^0.16.8. Two other official samples carry the same Stale label. `zoomapps-texteditor-vuejs` is a Collaborate sample using Vue and Y.js, last updated Oct 2023 on SDK ^0.16.7. `zoomapps-serverless-vuejs` is a serverless sample using Firebase, last updated Aug 2024 on SDK ^0.16.21. By comparison, the skill recommends `@zoom/appssdk` version `^0.16.26` for new projects.